**Oops, I shared a Claude chat with a public link and now I regret it. How do I take it back?**

You can switch the chat back to private from the same place you shared it:

1. Open the chat and click "Share" in the upper right corner. If that button isn't showing, click the three-dot menu "···" next to the chat's title and pick "Share session" or "Share chat."
2. Click the visibility dropdown.
3. Change the setting from "Public" to "Private."

Setting the chat to "Private" disables the direct link that you handed out.